**Q: Brand Voice plugin, LinkedIn example: "game-changing" is left out on purpose?**

Yes. The terminology note on the LinkedIn post, in the brand-voice-enforcement skill of Tribe AI's Brand Voice plugin, says the rewrite avoided "revolutionary" and "game-changing" and labels both as prohibited terms. This illustrates terminology compliance, which means that a brand's preferred terms are used and its prohibited terms are absent.

The two words are prohibited within the example, which is written for a fictional B2B SaaS company. During real enforcement, specifics are replaced with data from the user's actual brand guidelines and context. In the example post, a measurable result carries the claim: "23% fewer lost deals from delayed follow-up."